The Compliance API captures Claude Cowork sessions on Enterprise plans. Sessions via Claude, Claude Desktop, and Claude Mobile are all captured. Cowork is offered on both Team and Enterprise plans, and this Compliance API coverage is stated for Enterprise organizations where members see Chat and Cowork as separate options.